**Adding a plugin as an ordinary channel member**

A Slack channel member who wants Claude to pick up a new process in that channel can often act without waiting for an administrator. Claude Tag lets members add plugins, which are bundles of one or more skills, to a channel they belong to, provided no admin has restricted editing. Beyond those member additions, configuring plugins and skills is the job of an Owner or a Claude Tag admin.